Three narrow situations let Anthropic hold specific records under encryption that it manages itself, even for a customer who supplies the key. One is contractual: a violation of Section D.4 of the Commercial Terms of Service, or of equivalent terms in another applicable agreement with Anthropic. Another is an exigent risk of serious harm, and the remaining one is a legal requirement to retain records. Together they make up limited preservation outside your key, the exception to customer-managed encryption keys (CMEK).